Deployment experience reports are in scope for the Model Context Protocol (MCP) Authorization Interest Group. Such a report describes how an implementer integrated the current MCP authorization spec with a real authorization server, and where the spec falls short. The parts of the spec involved are OAuth 2.1, RFC 9728 Protected Resource Metadata, RFC 7591 Dynamic Client Registration, and Client ID Metadata Documents.